**Q:** Our nightly job on Claude Platform on AWS can create message batches, but the cleanup step that stops stuck batches and removes old ones has no permissions yet. Is there a single "manage batch" action?

**A:** No. Each of those Message Batches routes has its own IAM action under the `aws-external-anthropic` prefix:

| Route | Action |
| --- | --- |
| `POST /v1/messages/batches` | `CreateBatchInference` |
| `GET /v1/messages/batches` | `ListBatchInferences` |
| `POST /v1/messages/batches/{id}/cancel` | `CancelBatchInference` |
| `DELETE /v1/messages/batches/{id}` | `DeleteBatchInference` |

A cleanup step that finds batches, cancels some and deletes others needs the last three. Watch the spelling: the list action is plural, `ListBatchInferences`, while the others are singular. CloudTrail records all four as Data events, meaning high-volume, data-plane operations.